**Q: In the S&P Global earnings preview template, adding the script tag for chartjs-plugin-annotation should be all it takes, no extra setup?**

Not according to the template. The report template for the earnings-preview-beta skill (S&P Global plugin, anthropics/financial-services repository) loads chartjs-plugin-annotation from a CDN and states that the CDN-loaded plugin must be explicitly registered with Chart.js. After its script tag loads, the plugin is available as a global, so the template checks for it and registers it at the start of the chart script:

```js
if (window['chartjs-plugin-annotation']) {
  Chart.register(window['chartjs-plugin-annotation']);
}
```

The template's notes mark this as critical: registration has to happen before charts are created. The code is already included in the template's script block.